**Glossary for planning an eval of a Claude-powered application**

**Eval.** A set of input examples, a way to run the app against each input, and a way to grade each output.

**Entry point.** The function, endpoint or script that accepts a user input and returns the output that matters. For eval purposes this is what "the app" means for a given flow, and everyone involved should agree on it before anything is built.

**Case.** One example fed to the entry point. Cases have no mandatory schema; a case is complete when it holds everything the entry point consumes. A bare prompt string is often enough. Other flows need a prompt with a PDF, a user profile, a conversation prefix, or a path to a docker image for an agentic environment.

**Grading target.** The part of a multi-turn conversation that receives a score. Three options exist: the final response alone, each assistant turn independently, or the trajectory as a whole. The choice is made up front.

**Stubbed tool.** A stand-in for a real tool, optionally replaying canned results. Stubs are warranted when a tool has real-world side effects, such as sending emails, writing to databases or deleting files, or when it depends on live external state that has since changed. The eval then scores the model's tool calls and response text, not the downstream effect.

**Health checklist.** A list of requirements in five areas: task design, harness design, metrics hygiene, grader design, and whether the eval can detect the change of interest. During construction the runner, grader and case set meet each item by default. The same list verifies an eval that already exists, and it is run once more on a new eval before the first full paid pass.